**Secrets, weak crypto, injection and access flaws in pull requests**

Hardcoded secrets, sensitive data logging, information disclosure and PII handling violations are grouped as data exposure in the detection list that Anthropic's README gives for the claude-code-security-review GitHub Action. The list places weak algorithms, improper key management and insecure random number generation under cryptographic issues, and missing validation, improper sanitization and buffer overflows under input validation. It names XXE along with SQL, command, LDAP, XPath and NoSQL injection as injection attacks. Broken authentication, privilege escalation, insecure direct object references, bypass logic and session flaws fall under authentication and authorization.